Bundle plugin management in the Claude Tag API (beta, Claude Enterprise only) needs two things beyond the API's general prerequisites. The first is the ID of the Bundle, the object that loads plugins into Claude's Slack sessions; this ID begins with `capp_`. The second is an Enterprise Admin API key stored in `ANTHROPIC_API_KEY`. That key carries three scopes: `read:claude_tag` for reading the Bundle's plugins, `write:claude_tag` for changing them, and `read:plugins` for finding the IDs of your organization's plugins.